A smart-home assistant gets its tools from a server whose list grows whenever a resident pairs a new device. Its pre-migration test passed on Claude Fable 5.1, and the developer is ready to call the work finished.

One more run is needed. The assistant uses the MCP connector without pinning the server's tool list, so that list can change between requests. The prefix check, which returns a 400 error on Claude Fable 5.2 when thinking blocks come back after an edit to `system`, `tools`, or earlier messages, treats this case according to which model wrote the blocks. A changing tool list is an edit for Claude Fable 5.2 thinking blocks. For blocks from Claude Fable 5.1 or Claude Opus 5.5, it's not. A pass on the current model therefore can't reveal the problem, and the prefix check failure test should also run against `claude-fable-5-2`.